The response from the Claude Compliance API local session messages endpoint (Claude Enterprise organizations, sessions on users' machines) has three top-level fields: a `session` envelope, a paginated `data` array of `compliance_local_session_message` records, and `next_page`. The envelope looks like this:

```json
"session": {
  "type": "compliance_local_session",
  "id": "clls_01HxKpLmNoPqRsTuVwXyZaBc",
  "organization_uuid": "9a1e0000-0000-0000-0000-000000000000",
  "workspace_id": "wrkspc_01SvYKoWVRVHoEbwESNvzYdR",
  "user": {
    "id": "user_01GpKpLmNoPqRsTuVwXyZaBc",
    "email_address": null
  },
  "product_surface": "cowork",
  "created_at": "2026-07-09T14:02:11Z",
  "updated_at": "2026-07-09T14:02:38Z",
  "tags": {
    "cost_code": "CC-4410"
  }
}
```